The rate-limit headers of the Claude Tag API (beta, for Claude Enterprise organizations only) report on the budget that a request was checked against:

* `anthropic-ratelimit-requests-limit`
* `anthropic-ratelimit-requests-remaining`
* `anthropic-ratelimit-requests-reset`

The response's status doesn't affect whether they appear. What matters is that the API checked the request against its budget. A request refused earlier, for example because its key, scope, or headers are wrong, carries none of the three.